A market analyst named Tomás is drafting a note on tools that let people without programming backgrounds ship software. His editor asks for one number showing whether the resulting apps get real use, along with who stated it and when it applied.

Tomás can cite the description of Fabian Hedin's Code with Claude session, "How Lovable vibecodes production software at scale". Hedin is Cofounder and CTO of Lovable. According to that description, software built on Lovable was serving 600M+ monthly sessions, meaning more than 600 million, at the time of the session.

Two details keep the citation accurate. The figure counts monthly sessions, so Tomás should not report it as a number of users or apps. It also describes the software built on Lovable, and it comes from the session description, so his note attributes it there and ties it to the time of the talk.